**`CLAUDE_STREAM_IDLE_TIMEOUT_MS` and `CLAUDE_CODE_RETRY_WATCHDOG` on Amazon Bedrock**

`CLAUDE_STREAM_IDLE_TIMEOUT_MS`, set to `300000`, undoes a change to Amazon Bedrock requests made in Claude Code 2.1.354 (December 21, 2026).

```
CLAUDE_STREAM_IDLE_TIMEOUT_MS=300000
```

The change covered requests with betas off and requests made after a failed stream. Those requests began to wait up to 15 minutes and to retry less. The new behavior does not apply when `CLAUDE_CODE_RETRY_WATCHDOG` is set.